### Shell access in Claude Managed Agents

**Asked:** Can the agent run commands in a terminal? And does anything change once async tools are in play?

**Answered:** Yes on both counts. The built-in toolset of Claude Managed Agents (beta) includes a tool named `bash`, which runs bash commands in a shell session. It's enabled by default when you include `agent_toolset_20260401` in the agent configuration.

Async tools change how calls are made. In a session that has them, the agent calls its tools from scripts, and several of those scripts can use the shell. If you've been picturing a single script with the shell to itself, that assumption doesn't hold for a session with async tools.